`unwrap()`, spelled `Unwrap()` in Go and named `verify()` in Rust, handles an incoming Claude Managed Agents (beta) webhook in a single step: it checks the signature and parses the event. It reports an error in two cases, an invalid signature and a payload more than 5 minutes old. The helper exists in every SDK except C#. Each delivery that it checks arrives with three headers: `webhook-id`, `webhook-timestamp`, and `webhook-signature`.